Early stopping is a pattern in Claude Fable 5.2 in which a turn on a long, multistep task closes before the requested job is complete. It takes three recognizable forms: the model writes out the steps still outstanding, it offers to carry on if the user wishes, or it halts at a routine obstacle such as a timeout. The effort level, which sets how much the model thinks and how many tool calls it makes, affects how often this occurs. Runs at `low` and `medium` effort stop early more frequently.